**Q: My assumption is that AI models see images too blurrily to read fine print. No way Claude can read a tiny legal footer on a banner, right?**

That assumption doesn't fit Claude Opus 5.5, which reads images at high resolution, up to 2,576 pixels on the long edge. At that resolution, the small details that decide whether an asset matches its rules come through clearly: a hex color value, which version of a logo is in use, or a line of legal text. This helps on both sides of a brand audit. Opus 5.5 can read the small text in a guidelines document and then match it against the same detail in your banners, tiles and other image exports.